`evaluation.type` and `reason_code` describe how a Claude Managed Agents tool call was checked: the first names the permission policy, and the second gives the reason for an `ask` or `deny` under the `auto` policy. Known values include `always_allow`, `always_ask` and `auto` for the type, and `high_risk` and `indeterminate` for the code. Write any client that reads tool-use events so that it tolerates a value it doesn't recognize in either field.